Kenji leads a mobile team and is choosing a name for the plugin catalog his developers will share. He likes `@mobile tools!` and wants to know whether it will work.

It won't work in Claude Code, because the catalog's name becomes part of every plugin id. A plugin id has the form `plugin@marketplace`, for example `my-plugin@my-marketplace`, where a marketplace is the catalog that plugins are installed from. The part after `@` comes from the `name` field in the marketplace's `marketplace.json`. Each part of the id is limited to the letters a-z and A-Z, digits, ".", "_" and "-", and its first character must be a letter or a digit. Kenji's idea contains a space, `@` and `!`, and it begins with a symbol. A name such as `mobile-tools` satisfies the rule:

```json
{ "name": "mobile-tools" }
```